A reader meeting a headline claim in a trial forecast first wonders whether it is real, whether others have done it, and whether it could be a misread. The possible misread is left to a verification pass. The other two questions are answered in the report's text, which supplies a primary source with the exact figure and its condition, along with 2–3 named trials or programs (ids included) that actually did the thing or showed the number. This evidence standard is set by the style guide of Anthropic's Clinical Trial Forecast skill.